# Looks wrong, is intended: a troubleshooting list for large floor views

A plant with many machines may see things on the `daily-production-report` floor schematic (Claude for Manufacturing plugin, anthropics/claude-plugins-official) that resemble errors. Each item below is specified behaviour. OEE stands for overall equipment effectiveness.

**The floor is split into several drawings.** With more than 60 confirmed machines drawn, the view uses By area mode. Each zone gets its own schematic and legend line, and the zones follow the order of the plant's drawing.

**A mostly healthy zone has a poor colour in the overview.** The plant overview that precedes the zone schematics colours each zone's block by its worst machine. The counts beside it give the spread, for example "Cell 3: 2 poor, 1 watch, 9 OK".

**An irregular zone appears as a rectangle.** Non-rectangular zones are drawn from outline points only when the layout holds them. Without the points, the zone is drawn as its bounding box.

**Every machine is a box, and the spacing is off.** Real machine shapes are not reproduced, and positions are approximate. A line on the view says that positions are schematic, not to scale.

**Availability reads above 100%.** The value is printed as it is and is not clamped. The machine's fill colour follows OEE, not availability.

**A machine says "provisional".** Its figures rest on an unapproved normalization, and the report's tables mark it the same way.

**A machine name is cut short.** The name is abbreviated before anything else so that the state word, such as `WATCH` or `NO DATA`, can stay. Text is not shrunk below the house `--text-xs` size, and the full name is in the table.